**Why Claude Code searches on demand instead of indexing**

*Q: I've worked with code search for years and I always assumed a full index beats ad hoc lookups. Isn't skipping the index a weakness in Claude Code?*

Anthropic's finding is the opposite. It considers Claude Code's approach, which is searching the codebase with a search tool and reading files on command, to be more effective and more flexible than indexing the full codebase. The reason Anthropic gives is that Claude Code is very good at knowing how to sift through a codebase and gather the context it needs on the fly. So Claude Code neither indexes your whole codebase nor stores information about it in a vector database; it relies on its system prompt and its navigation tools.